# Decision Guide: zoom-meeting-sdk-macos in the Zoom Plugin

**Does the skill fit the project?** The `zoom-meeting-sdk-macos` skill, part of the Zoom plugin for Claude in anthropics/knowledge-work-plugins, fits when Zoom meetings are being embedded in a macOS app. Its stated scope takes in default or custom UI, authentication with PKCE plus SDK auth, host start and join flows, and controllers for desktop meeting features.

**Which phrases does it list?** The frontmatter (the metadata at the top of the skill's `SKILL.md`) marks the skill `user-invocable: false` and gives trigger phrases. Among them are "meeting sdk macos", "zoom macos sdk", "mac custom ui", "mac default ui", "join meeting mac" and "start meeting mac".

**Which file answers which need?** The skill routes to supporting files, and `macos.md` comes first in its order.

| Need | File |
|---|---|
| A starting point | `macos.md` |
| The lifecycle workflow | `concepts/lifecycle-workflow.md` |
| The architecture | `concepts/architecture.md` |
| A join/start example | `examples/join-start-pattern.md` |
| High-level scenarios | `scenarios/high-level-scenarios.md` |
| A reference map for macOS | `references/macos-reference-map.md` |
| Environment variables | `references/environment-variables.md` |
| Versions and compatibility | `references/versioning-and-compatibility.md` |
| Common issues | `troubleshooting/common-issues.md` |
| A quick preflight or debugging pass | `RUNBOOK.md` |

**What if the integration is broken?** Two files relate to failures. `troubleshooting/common-issues.md` is the ninth and last item in the skill's "Start Here" list. `RUNBOOK.md` appears separately under "Operations", where it is presented as a checklist for preflight and debugging that takes 5 minutes.